Major releases every two weeks, down from once a quarter, is a result that Rakuten's General Manager of AI for Business, Yusuke Kaji, reported to Anthropic when discussing Claude Managed Agents. He added that the faster pace came alongside attention to keeping growth financially sustainable. The figure refers to the products overseen by one person working with agents, Rakuten product manager Shoko Sakamoto.